Analytics in Claude Enterprise has a page where admins can track Auto, the model router that picks a Claude model for each chat. Announced as new on December 14, 2026, the page shows how many members and chats use Auto, which models handle those chats, and how usage and spend have changed since Auto was enabled.